People inside your own organization must review Safety Cases when a workspace on Claude Platform on AWS uses your bucket under Enterprise Frontier Safeguards, which is in beta. The duty moves to them because Anthropic Human Review has to be turned off in that arrangement. The setup step that brings this requirement is called customer-owned storage.